The Compliance API's effective organization settings endpoint is called with a linked organization's UUID in the path and a Compliance Access Key in the `x-api-key` header, as in this cURL request:

```bash
curl --fail-with-body -sS \
  "https://api.anthropic.com/v1/compliance/organizations/91012d09-e48b-438e-a489-1bebfd8fa6f9/settings" \
  -H "x-api-key: $ANTHROPIC_COMPLIANCE_ACCESS_KEY" \
  -H "anthropic-version: 2026-10-21"
```

Its JSON response has `type` set to `"effective_organization_settings"`, an `organization_id`, a `settings` array and an `api_keys` array.